An export sales rep has started covering new markets, and the helpdesk technician must check and revise the list of countries tied to her outgoing calls. In the Zoom Phone API this lives at the `outbound_calling/countries_regions` path. The Zoom plugin's Phone inventory in Anthropic's knowledge-work-plugins repository shows two operations there: GET gets that level's outbound calling countries and regions, and PATCH updates them. For one user the calls are:

```
GET   /phone/users/{userId}/outbound_calling/countries_regions   GetUserOutboundCallingCountriesAndRegions
PATCH /phone/users/{userId}/outbound_calling/countries_regions   UpdateUserOutboundCallingCountriesOrRegions
```

That GET and PATCH pair exists at all four outbound calling levels: account, site, user and common area. Had the request concerned a whole office, the technician would use `/phone/sites/{siteId}/outbound_calling/countries_regions` instead, and for the account `/phone/outbound_calling/countries_regions`. The base URL is `https://api.zoom.us/v2`.